**What the PR Review Toolkit produces and how to read it**

The PR Review Toolkit (`pr-review-toolkit`) is a plugin in Anthropic's `claude-plugins-official` repository, released under the MIT license. It bundles six review agents, each focused on one aspect of code quality in a pull request (PR): comment-analyzer, pr-test-analyzer, silent-failure-hunter, type-design-analyzer, code-reviewer and code-simplifier.

Although their subjects differ, the plugin's README says that all six agents report in a structured, actionable form. A report identifies each issue clearly, gives specific file and line references, explains why the issue is a problem and suggests how to improve the code. Findings are prioritized by severity.

That ordering underlies one of the README's tips: because the agents prioritize their findings, the developer should address the critical issues first. The other tips concern timing and scope. A focused review comes from targeting specific agents. The agents should be run proactively, before a PR is created rather than after, and run again once fixes are in place to verify them. The README also cautions against over-use and recommends concentrating on changed code instead of the entire codebase.

The toolkit can be used alongside other tools. According to the README, it works well with build-validator, which runs the build and tests before review, and it can be combined with the custom agents that a project defines for itself.